**Publishing default on Claude Team plans**

The Publishing setting, which controls how users submit skills and plugins to the organization library, starts as "Open" on Claude Team plans. "Open" means submissions are published without review. There is one exception: if the organization already had the older "Share with organization" setting turned off, the default is "Off" instead.